Development overhead at Hume AI went down because of a model's extensive context handling for long conversations and its built-in safety features, Anthropic's case study says. Serving diverse use cases depended on that model following complex prompts reliably, while interpreting user expressions drew on its emotional intelligence. The model given credit for all of this is Claude, described without a version number.